Revvity Signals AI is a listing in the Claude marketplace. Its tagline describes it as "Natural language access to Signals electronic notebook." The listing connects Claude.AI assistants to the Revvity Signals scientific intelligence platform, so that a person working in Claude.AI can use ordinary language to reach the Signals notebook.